Reviewing a pull request for a translation agency's project bot, a developer sees an access token appended to the address of the agency's job-tracker server. The author couldn't find a better place for it in the bot's definition.

The definition has no place for it by design. In Claude Managed Agents, an agent's `mcp_servers` array only declares which MCP servers (servers that supply tools) the agent connects to. Each entry holds `{type, name, url}` and no authentication.

The token belongs in a vault, the resource that stores credentials. The fix has three steps:

1. Remove the token, leaving the entry with `type`, `name` and `url`.
2. Store the credential with the SDK method `client.beta.vaults.credentials.create`.
3. Attach the vault when creating each session, through the session's `vault_ids`.

Every MCP server that the agent uses should have a vault credential before the first run.